No per-person handoff is needed when an engineering lead wants the whole workspace to have a deployment workflow Skill on Claude Platform. A single upload makes it available to all workspace members, and later versions and management tasks are handled programmatically as well. The Skills API provides this workspace-scoped distribution for Agent Skills. Teams on Claude Models on Google Cloud (Anthropic managed) should expect different sharing behavior.